**When nobody needs to watch the agent work**

Some programs care about an agent's messages only once the run is over. For them, showing Claude's text and tool calls at the moment of arrival is unnecessary: each message can be stored as it comes in and examined when iteration has finished. With the Claude Agent SDK the storing happens inside the usual loop over `query`, shown here in TypeScript:

```typescript
const messages = [];
for await (const message of query({
  prompt: "Review utils.py for bugs that would cause crashes. Fix any issues you find.",
  options: { allowedTools: ["Read", "Glob"], permissionMode: "acceptEdits" }
})) {
  messages.push(message);
}
```